Message Batches API requests follow a polling model: the client polls for results, and no uninterrupted network connection is required. Networks differ in reliability, so this design can help a Claude API developer manage the risk of network issues. It is one of two options to consider for long-running requests, especially those over 10 minutes, with the streaming Messages API being the other.